**Q: Running the claude-cookbooks research agent in local Docker means I have to stand up a web server, right?**

No, a server is only one of the two options. Tier 1 (Local Docker) of the Claude Agent SDK research agent hosting example in Anthropic's claude-cookbooks repository gives you two paths with the same image:

- **Ephemeral**: no server at all. The container handles one prompt and exits.
- **Hybrid**: a server runs and accepts messages over HTTP, and sessions are persisted so that conversations survive container restarts.

Choose the ephemeral path when there is no conversation to resume, and choose the hybrid path when you want to send follow-up messages to the agent.